**Q: We're adding a validation regex for skill IDs before calling the Claude API's Get Skill endpoint. They're always `skill_` plus a fixed number of characters, right?**

Don't build on that assumption. The endpoint `GET /v1/skills/{skill_id}` has one path parameter, `skill_id`, and it is defined only as a string that uniquely identifies the skill. The format and length of skill IDs may change over time. A sample ID such as `skill_01JAbcdefghijklmnopqrstuvw` shows one possible shape, but a regex or a fixed-width column tied to that shape could reject valid IDs later. Store the ID as an opaque string of variable length and pass it unchanged into the URL.